**Ordinary system messages are permanent; self-clearing ones aren't**

An ordinary mid-conversation system message, a `role: "system"` entry on a Claude model that accepts them, announces a change in instructions. An application sends one only when something has changed and then leaves the wording alone for the rest of the conversation. On models with preserved thinking, deleting or rewording the message invalidates the thinking that came after it. That permanence makes it a poor fit for a reminder that should apply to a single turn. For that case, the Claude API offers a system message that clears itself.